A survey platform's Claude connector has a tool that summarizes responses and attaches a spreadsheet. Ricardo needs to decide what the tool does when the calling client gives no sign that it can receive files.

Under Claude's file transfers (the experimental MCP extension `io.modelcontextprotocol/files`), each tool call can declare `download` support in `params._meta`. If a call doesn't declare it, the server responds without a download target, the object that says where Claude gets a file. In `content`, Ricardo's tool should say that no file was delivered and, if it can, where the user can get it, such as the platform's exports page. That suits the summary tool, which is still useful without the spreadsheet. For a tool that can't work without the download, the server returns error `-32021` and doesn't run the tool.